**Does the Managed Agents beta header change between clouds?**

*We prototyped deployments against Anthropic's API directly and may move to AWS or Google Cloud later. I assumed each platform has its own beta flag. Right?*

No, the value stays put. Anthropic's curl examples for Create Deployment (`POST /v1/deployments`, part of the Managed Agents beta) all carry this line:

```bash
-H 'anthropic-beta: managed-agents-2026-04-01'
```

You will find it unchanged in all three variants: the direct Claude API at `api.anthropic.com`, Claude Platform on AWS, and Google Cloud (Anthropic managed). So if your code stores the beta header as a constant, that constant can be `managed-agents-2026-04-01` for each of those targets when you create a deployment.